Only one of the three certificate options for a Claude Enterprise MCP tunnel, **Your own server certificate**, allows deployment from plain manifests. With that option chosen, the output that you saved from `helm template` for review also serves as the thing you deploy. Feed it to Kustomize or to `kubectl`, then wait on the deployment's rollout. The file is `rendered.yaml`:

```bash
kubectl apply -f rendered.yaml
kubectl -n mcp-tunnel rollout status deployment/mcp-tunnel
```